**Q: I've saved twenty dream experiences in the app Claude built and done zero of them. Any way to get from the list to actual planning?**

Ask Claude to add a button that generates a ready-to-use prompt for a future Claude conversation, pre-filled with context about the item. Claude Academy's bucket list example calls it "Make this happen" and puts it on each saved card. Request that clicking the button show a prompt you can copy, containing the experience name and your description, followed by a request for Claude to help you research how to accomplish it. You then paste that prompt into a new Claude chat and do the research and planning there.